Task first, material in the middle, safeguard last: that is the layout of Anthropic's example prompts for curbing hallucinations, the false or context-contradicting statements Claude can sometimes make. The press release example begins this way:

```text
Draft a press release for our new cybersecurity product, AcmeSecurity Pro, using only information from these product briefs and market reports.
<documents>
{{DOCUMENTS}}
</documents>
```

Its claim-checking instruction follows the closing tag, just as the uncertainty and quote-extraction instructions follow `</report>` and `</policy>` in the companion examples. The placeholder `{{DOCUMENTS}}` is a template variable, and the wrappers around it are XML-style tags.